**Linked for the Cyber Verification Program, with one step left**

A team that builds a vulnerability-triage tool for its own security staff has linked its AWS account to the Anthropic organization that has the Cyber Verification Program. The account's page shows **Linked**, and the lead developer is about to close the ticket.

The work isn't finished yet. For the Cyber Verification Program, on an AWS account or a Google Cloud project, linking in Anthropic's Verification Portal leaves one more thing to do: turn on program access for the linked account. The link and the program access are separate steps, and the second comes after the first.

His checklist therefore runs in this order: link the account, click **Verify** and **Done**, confirm the **Linked** status, and then turn on program access for that account. Anthropic's Linked cloud accounts page covers how to turn it on.